To advise a small executor without using an Opus, Fable or Mythos model, a developer working with the beta advisor tool has Sonnet and Haiku options. The executor performs the task and the advisor gives it a plan or course correction. Five such advisors are valid when the executor is Claude Haiku 4.5: `claude-haiku-5-5`, `claude-sonnet-4-6`, `claude-sonnet-5`, `claude-sonnet-5-5` and `claude-sonnet-5-6`. No other Haiku model qualifies, and naming Claude Haiku 4.5 in both roles is an invalid pair that returns a `400 invalid_request_error`.